The Environments Work endpoints are called by a worker that you write yourself when you run self-hosted Claude Managed Agents (beta) on Claude Models on Google Cloud (Anthropic managed). A setup that uses the worker helpers is different: the helpers take care of the claim and keep-alive loop, so your code makes no direct calls to the claim and keep-alive endpoints. Queue statistics and stop calls are separate from that loop and run from your monitoring or operations tooling.